**Worked example: equipping an investment analyst on Claude Enterprise**

An analyst at an investment firm has to prepare a sector review. The job has four parts, and the firm's administrator matches a Claude offering to each one.

*Part 1: market data.* The firm uses FactSet and PitchBook. Both are among the market data connectors in Claude for Financial Services, Anthropic's industry solution for the sector. A connector links Claude to an outside data source, and this solution also has connectors for S&P Global, Moody's, Morningstar, LSEG, Aiera and Daloopa. The administrator points the analyst to the workflows, prompting strategies and skills that come with the solution.

*Part 2: the firm's earlier work.* The analyst remembers that colleagues wrote about the sector but doesn't know where the material is stored. Enterprise Search fits this need, since it searches across the organization's connected data sources from within Claude.

*Part 3: the numbers.* The comparison lives in a workbook, so the analyst uses Claude in Excel. It helps with formulas, analyzes the data and creates the charts, all within Excel.

*Part 4: the presentation.* Claude in PowerPoint generates a slide deck directly inside PowerPoint, and the analyst has it edit the slides after a manager comments on the draft.

The administrator's final list has four entries: Claude for Financial Services for market data, Enterprise Search for internal material, Claude in Excel for analysis, and Claude in PowerPoint for the deck.